**A display setting that background sessions ignore**

Mei, a platform engineer, chose Claude Code's classic renderer with `/tui default`. When she opens a background session with `claude attach`, it still takes over her whole terminal. She adds `CLAUDE_CODE_DISABLE_ALTERNATE_SCREEN=1`, sees no change, and starts drafting a bug report.

This is intended behavior. Background sessions opened from agent view or `claude attach` always use fullscreen rendering, the research preview mode of the Claude Code CLI. Neither the `tui` setting nor `CLAUDE_CODE_DISABLE_ALTERNATE_SCREEN` applies to them.

The reason lies in how attaching works. The attaching terminal enters the alternate screen buffer, the separate screen that programs like `vim` and `htop` draw on, to show the session. The classic renderer has no scrollback or mouse handling there. Mei can drop the report, because no change to those two controls alters an attached session.